**I'm just starting out as a developer. If agents write the code, what does Anthropic think my job will actually be?**

Anthropic's 2026 Agentic Coding Trends Report predicts a move from implementer to orchestrator. It notes that building software used to mean primarily writing code, although software engineering roles always involved many other skills. In its forecast, the primary human role in building software becomes orchestrating the AI agents that write code, evaluating their output, providing strategic direction, and ensuring the system solves the right problems for the right stakeholders. An orchestrator, in this sense, directs and checks the agents' work and makes sure the system as a whole solves those problems correctly.